How should an application build its next request when Claude's reply held both thinking blocks and a tool call? Take an order-status bot on the Claude API. It runs the lookup, keeps Claude's reply exactly as received with every block intact, and adds the lookup's output afterward as a `tool_result`. Resending the whole assistant message unedited and then appending the result is the pattern that resolves the HTTP 400 error `` `thinking` or `redacted_thinking` blocks in the latest assistant message cannot be modified ``.